**I've always tidied up chat history between turns, rewording old messages and so on. Can I keep doing that with thinking turned on in the Claude API?**

Drop that habit for conversations that use thinking. Add to the `messages` list and leave what is already there untouched. The reason is preserved thinking, which ties each thinking block (a block holding Claude's reasoning) to the content that came before it. An edit to an earlier message changes the content that later blocks are tied to.

In practice, each new question, each assistant response and each set of tool results goes on the end of the list. The thinking blocks themselves must also go back unchanged: in a tool loop, editing or rebuilding them makes the API return a 400 error.